# Design note: tables for a Code Artifact inventory

This note describes how to store the output of `GET /v1/compliance/apps/code/artifacts`, the Claude Compliance API endpoint that lists Artifacts under a parent organization.

**Artifact table.** Every object in `data` carries `id`, `artifact_type`, `name`, `organization_uuid`, `owner_user_id`, `published_version_id`, `read_mode`, `updated_at`, `user` and `versions`. The first eight are scalar values and become columns. The `user` object flattens into two more columns, and the `versions` array gets its own table. The primary key is `id`, stored as text, since it is a tagged ID that in Anthropic's example response carries the `cart_` prefix (`cart_01Tu9VwXyZaBcDeFgHiJkLmN`). The columns for `name`, `owner_user_id`, `published_version_id`, `updated_at` and `user` must accept null.

**Version table.** A version entry holds `id`, `created_at` and `name`. Its identifier is an opaque string such as `1741803761-9f3a`, so it is stored as text and never split into parts. In the example response, the Artifact's `published_version_id` is the same string as the `id` of its version entry, so the design joins the two tables on it. Claude Docs and Claude Sheets produce no join, because their `versions` array is empty and their `published_version_id` is null. The array covers up to roughly 20 of the most recently published versions, and older ones are not retained.

**Time columns.** In the example, the Artifact's `updated_at` is `2025-03-14T09:05:17.456789Z` and the version's `created_at` is `2025-03-12T18:22:41.123456Z`. Both are UTC date-time strings with six fractional digits, so the columns need microsecond precision. An `updated_at` of null marks an Artifact published before the field was recorded. Such Artifacts never match an `updated_at` filter, so a complete load omits time filters.